Hannah is a research software engineer who published a Python MCP server on PyPI. She needs to prove she owns it in order to list it, but she doesn't want an ugly machine-readable line cluttering her project page.

The MCP Registry (in preview) confirms ownership of a PyPI package by searching the package README, which PyPI shows as the package description, for a string of the form `mcp-name: $SERVER_NAME`. The string is allowed to sit inside a comment, so visitors never see it:

```markdown
# Database Query MCP Server

This MCP server executes SQL queries and manages database connections.

<!-- mcp-name: io.github.username/database-query-mcp -->
```

The part after `mcp-name:` MUST be the same as the server name in her `server.json`. Here that means `"name": "io.github.username/database-query-mcp"`; the PyPI project name `database-query-mcp` alone would not match.